An IT administrator is planning a Rust job that audits his company's Anthropic credentials, edits some of them, and ideally mints new ones and removes old ones. Before designing it, he needs to know how much of that the SDK covers.

In the Anthropic Rust SDK (`anthropic-sdk-rust`), `client.organization().api_keys()` has three methods:

- `list(ApiKeyListParams)` calls `GET /v1/organizations/api_keys` and returns `Page<ApiKey>`.
- `retrieve(ApiKeyRetrieveParams)` calls `GET /v1/organizations/api_keys/{api_key_id}` and returns `ApiKey`.
- `update(ApiKeyUpdateParams)` calls `POST /v1/organizations/api_keys/{api_key_id}` and returns `ApiKey`.

The audit fits `list` and `retrieve`, and the edits fit `update`. The accessor has no create method and no delete method, so the minting and removal steps of his plan can't be written as calls on `api_keys()`.